Gareth usually pastes keys straight into `kubectl` commands and scrubs his shell history afterward. Setting up Claude Code runners on Kubernetes, he'd rather the key never land there.

A Claude Code self-hosted environment, in public beta on Team and Enterprise plans, gives its runners an environment secret, the value from the admin UI's **Copy environment key** step. Loading it from a local file keeps it out of history. He creates the namespace first, then opens the file for input:

```bash
kubectl create namespace claude-runners
(umask 077 && cat > ./environment-secret)
```

He pastes the value, presses Enter, then Ctrl-D. Next he builds the Kubernetes Secret from that file:

```bash
kubectl create secret generic claude-runner-environment-secret -n claude-runners --from-file=environment-secret=./environment-secret
```

As the last step, he deletes the local `./environment-secret` file.